In an incident rollback, the Spend Limits API's `DELETE` endpoint covers one of two cases. It clears a per-user override, meaning a limit written for one Claude Enterprise member, and it is the right call when that member had no override before the temporary raise. If the member did have one, restore the spend limit you recorded before raising it. Run the rollback when your incident system marks the incident closed, using an Enterprise Admin API key with `write:spend_limits`.

```
DELETE /v1/organizations/spend_limits/{spend_limit_id}
```